**Worked example: responding late in the 7-day window**

A reviewer uses Enterprise Frontier Safeguards (beta) with an Amazon S3 Case bucket, where Anthropic writes Safety Cases, its requests to investigate a set of messages. Teams get 7 calendar days to respond. Suppose the reviewer finishes on the final day and, still inside the window, writes this response file to `review-responses/rvc_01Hq3Zt8KpWv5NcR2yLbXs7D.json`:

```json
{
  "schema_version": 1,
  "case_id": "rvc_01Hq3Zt8KpWv5NcR2yLbXs7D",
  "submitted_at": "2026-11-25T16:02:10Z",
  "determination": "no_violation"
}
```

All four required fields are present, and `policy_categories` is left out, as `no_violation` permits. Assume that the file also meets the other rules, such as using the bucket's default encryption.

The deadline passes and the Safety Case file still has `status.type` set to `open`. The response is not late. A valid file written inside the 7 days is counted regardless of whether Anthropic gets to it afterward.

The next day the reviewer opens the Safety Case file again. Anthropic has read the response and rewritten the file with `status.type` set to `closed`, but `status.reason` is `null`. That value is possible even when Anthropic has the response, so the reviewer cannot take it as a sign of loss, and it offers no confirmation either.

Because this team is on Claude Platform, the reviewer reads the same case through the Safety Cases API. The file can leave the reason empty, but the API always supplies one.